When a user tries to get an access token for an MCP server via enterprise managed authorization (auto-connect), the Claude Compliance API feed reports how the attempted token exchange turned out. Counting these events can understate failures, since several with an identical cause may appear as one until that cause changes. Refusals that happen ahead of any exchange attempt stay out of the feed, unless they are "identity_assertion_refused" or "connector_scope_not_granted" failures, named in `error_type`. GET `/v1/compliance/activities` returns these events under the type `mcp_server_managed_auth_token_exchanged`.